**Grouping the settings for renewing a Slack token (Managed Agents vaults, Ruby SDK)**

Everything about refreshing an OAuth access token is kept together in a Claude Managed Agents vault credential of type `mcp_oauth`. For Slack, that means the endpoint `"https://slack.com/api/oauth.v2.access"`, the client ID `"1234567890.0987654321"`, the scope `"channels:read chat:write"` and the refresh token `"xoxe-1-..."`. Ruby code collects these values in a hash and nests it inside `auth` under the key `refresh`.

```ruby
refresh_settings = {
  token_endpoint: "https://slack.com/api/oauth.v2.access",
  client_id: "1234567890.0987654321",
  scope: "channels:read chat:write",
  refresh_token: "xoxe-1-...",
  token_endpoint_auth: {type: "client_secret_post", client_secret: "abc123..."}
}

auth = {
  type: "mcp_oauth",
  mcp_server_url: "https://mcp.slack.com/mcp",
  access_token: "xoxp-...",
  expires_at: "2026-04-15T00:00:00Z",
  refresh: refresh_settings
}
```